**No errors, nothing changed in my prompt, yet the cache misses right after a user uploads a pile of images with captions. Why?**

That turn probably outran the lookback window. Each Claude API `cache_control` breakpoint searches backward at most 20 positions for a prior cache entry. Many text/image blocks, or a long sequential tool loop, can add more than 20 positions in one turn. The next request's breakpoint then fails to find the previous entry, and the miss is silent.

Either of two placements fixes it:

- Add an intermediate breakpoint every ~15 positions in long turns.
- Put the marker on a block within 20 positions of the previous turn's last cached block.

When counting, treat a run of consecutive `tool_use` blocks as one position, and likewise a run of consecutive `tool_result` blocks.